Twelve trial cases scored well, and the founder of a pet-sitting marketplace wants to record that figure as the starting score for the Claude feature that matches sitters to requests. The reviewed input set has seventy cases.

In `/claude-api build-eval`, the claude-api skill's eval-building workflow, those twelve are the pilot: an early run that precedes the full one. A finished eval leaves the user with four things: an input set they reviewed, a grading method they validated, a runnable script and a baseline number. The baseline comes from running the whole input set on the model the user cares about. A pilot can be reused as the baseline only if it already covered the whole set, and twelve of seventy does not qualify. All seventy cases therefore run on the model the founder cares about, after she agrees to the run, and that score becomes the baseline.